A university lecturer is preparing a lab in which students connect a small C++ program to a video session on Windows. She has ninety minutes and needs the smallest example that still shows every essential step.

According to the samples guide in the Zoom plugin for Claude, the simplest starting point among the Zoom Video SDK Windows samples is VSDK_SkeletonDemo. It holds minimal code to join a session and is the first step of the guide's recommended learning path.

VSDK_SkeletonDemo demonstrates five things: SDK initialization, JWT authentication, joining and leaving a session, the Windows message loop, and a basic delegate implementation. The JWT is the token passed when joining, and the delegate is the object registered with the SDK through `addListener`. The sample is in Zoom's official repository, https://github.com/zoom/videosdk-windows-rawdata-sample.